**Worked example: one option rewrites another**

This hypothetical case follows the rules of the Configuration Interaction Audit, stage 3 of the attack-surface-analysis skill in the Claude Security plugin for Claude Code.

A program has a security option, A, and a second option, B. While the configuration loads, B's value rewrites A's, with no error, warning or documentation.

**Step 1: name the pattern.** Loading code in which one option's value rewrites another's is a normalization override. A neighboring pattern is the precedence override, where a single internal variable can be written from two sources and one of them silently wins. Here two options are involved and B rewrites A, so the first name applies.

**Step 2: rank the finding.** The audit orders findings by how exposed the affected mechanism is and by how far the combination sits from the default configuration. The fewer changes an operator must make to produce this combination, the likelier it is to be deployed.

**Step 3: pick a fix.** The preferred remedy is to reject the A-and-B combination at configuration load with a clear error. Second in the order is repairing the normalization ordering so that A cannot be silently rewritten. Third is an explicit dependency, in which enabling one option requires the other and a notice is logged.

**Step 4: check compatibility.** No valid configuration may change behavior because of the fix. The program accepted this combination before, so rejecting it is a compatibility break. Claude is instructed to write the fix regardless and to label it a break in the report, where the user weighs it.